**Receiving tool input while Claude is still writing it**

A client on the Messages API can receive a tool call's input as Claude produces it, with no server step that holds the JSON and checks it first. The name for this is fine-grained tool streaming. Delivery is not always in small pieces: if the tool uses strict tool use (inputs that conform to its JSON Schema) and the model is later than Claude 5.5, the input may come in bigger chunks or in a single piece.